Tech 2030 is an internal strategy at the trading firm Optiver, led by CTO Lance Braunstein. It aims to give Optiver reusable platforms and faster research, to bring agentic workflows into engineering, research and core operations, and to let engineers turn their ideas into live impact in the markets. Claude is one of the technologies helping Optiver work toward that goal.